A first-year analyst is learning what to pull from a quarterly earnings call besides a few quotable lines. The `earnings-preview-single` skill in the S&P Global plugin (anthropics/financial-services) offers a template in its `transcript-extracts.txt` file. After the verbatim quotes, Claude is told to fill five more sections:

```
=== GUIDANCE (quantitative only) ===
=== KEY DRIVERS ===
=== HEADWINDS & RISKS ===
=== ANALYST Q&A THEMES ===
=== SYNTHESIS: THEMES TO WATCH NEXT QUARTER ===
```

Guidance entries are quantitative only: a metric with the range or point estimate as management stated it. Each key driver comes with a supporting data point. Headwinds and risks are quantified if a figure is available. The Q&A themes record what analysts pushed on, and the synthesis lists themes to watch next quarter. The file lives in `/tmp/earnings-preview/` and is written while the transcript is still in context.